GitHub's recursion guard stops pull requests created with the default `GITHUB_TOKEN` from starting `on: pull_request` workflows. An automated PR opened that way therefore gets no checks from those workflows. One workaround is a GitHub App; another is to do the validation first, inside the workflow that creates the PR, and treat that run as the CI evidence. The second approach is the one taken by `bump-plugin-shas`, the marketplace SHA-refresh action in the anthropics/claude-plugins-community repository.